A data analyst at a seed company installed her workflow tool yesterday and it ran. This morning she opened a new terminal, typed the same command, and the shell could not find the program.

The installation guide of the nextflow-development skill in Anthropic's bio-research plugin covers this under "Nextflow not found". The fix adds `~/bin` to the path in the shell configuration:

```bash
echo 'export PATH="$HOME/bin:$PATH"' >> ~/.bashrc
source ~/.bashrc
```

The path is the list of folders where the shell looks for commands, and `~/bin` is where the guide's quick install moves the `nextflow` binary. The first line appends the export statement to `~/.bashrc`, the bash configuration file. The second line loads that file into the terminal she already has open. She can then check the result with `nextflow -version`.